A solar-installer's quoting agent will run on a Google Kubernetes Engine (GKE) cluster that has both Cloud DNS and NodeLocal DNSCache. Seeing the cache, the developer reaches for `nodeLocalCache` in the values file of `cma-sandboxes`, the Helm chart that hosts one sandbox per Claude Managed Agents (beta) session.

The provider decides first. A cluster on Cloud DNS for GKE, which includes Autopilot clusters, uses this line whether or not the cache is present:

```yaml
gke: {dns: cloudDns}
```

The other form applies to kube-dns with NodeLocal DNSCache, the default on new Standard clusters:

```yaml
gke: {dns: nodeLocalCache, kubeDnsUpstreamIP: <address>}
```

This command prints the address to fill in:

```bash
kubectl -n kube-system get svc kube-dns-upstream -o jsonpath='{.spec.clusterIP}'
```

For the quoting agent's cluster, `cloudDns` is the correct choice.